An approval dialog in one app can end without anyone clicking it, because a teammate allowed the same Claude Managed Agents (beta) tool call from another client. An approval sent by a previous run of the same process counts in the same way. The rule comes from the TypeScript reference custom tool loop: whichever `user.tool_confirmation` for the call gets processed first settles it, regardless of origin. That openness extends to scripts, which is why API keys, Claude API access tokens and self-hosted worker cloud credentials must stay where a self-approving script can't use them.